Rillet, the Claude marketplace plugin that connects Claude to a user's Rillet general ledger, includes deletion tools in its published tool list. Ten of the listed names begin with `delete_`:

```
delete_a_bill
delete_a_bill_payment
delete_a_charge
delete_a_contract
delete_a_credit_memo
delete_a_customer
delete_a_product
delete_a_reimbursement
delete_a_usage_record
delete_a_vendor
```

Each name ends with the kind of record that it concerns, from bills and bill payments through to usage records and vendors.